**Membership changes with no recorded authorization route**

Some Compliance API entries about access to a Claude Code Security scan project do not say how the actor was authorized. An automated change is one example, since it involves no relationship between the actor and the project. Older events lack the information too, if they predate the field's introduction, so a gap alone does not prove automation. The field in question is `access_via`, on `claude_code_security_scan_project_member_updated` activities listed by `GET /v1/compliance/activities`.